Membership in another Anthropic access program can conflict with getting a beta on Claude Platform on AWS, because some of those programs can't run together with Enterprise Frontier Safeguards (EFS). Let Anthropic support or your account team know about each program in use across your organizations. One combination is explicitly allowed: EFS together with the Cyber Verification Program.